Pre-meeting prep and Post-meeting notes and follow-up are two skills in Anthropic's Claude for Financial Advisors plugin that cover either side of a client meeting. Pre-meeting prep consolidates information from connected systems, including a client's holdings, recent account activity and open items from prior meetings, into a single brief for the advisor to review. Post-meeting notes and follow-up turns a transcript into a client summary, a recap email and CRM tasks in one pass.